A maintainer in another time zone wants the Model Context Protocol (MCP) SDK maintainers' meeting moved, and she also wants the group to take on an area it does not cover today. She needs to know who can decide each request.

The MCP SDK Working Group is led by Felix Weinberger of Anthropic (GitHub @felixweinberger), whose term is ongoing. WG Leads, the group's leaders, decide meeting logistics and scheduling autonomously, and they also set proposal prioritization within the group on their own authority. Her scheduling request can therefore go to the lead and be settled there. Her second request is different, because expanding the working group's scope requires Core Maintainer approval. The lead cannot grant a scope expansion alone.